**Skipping the cache when Claude reads a URL**

*My Go app has Claude read a status page that changes often. I don't want a cached copy. Should I append a random query string to the URL?*

There is a setting made for this. The Anthropic Go SDK provides the web fetch tool as `WebFetchTool20260318Param`, and setting its `UseCache` field to false bypasses the cache:

```go
fetch := anthropic.WebFetchTool20260318Param{
    UseCache: anthropic.Bool(false),
}
```

The value goes through the `anthropic.Bool` helper, as written above. Web fetch is an Anthropic-defined tool, so `Name` and `Type` can stay at their zero values, which marshal correctly. To use it, wrap the struct in `anthropic.ToolUnionParam` with the matching `Of*` field and add that to the request's `Tools`.